**Registering a customer's AWS KMS key**

Suppose a customer's key is in AWS KMS and the customer has a user profile in your Claude API organization. Send the key's ARN together with the profile ID; the binding cannot be changed later.

```bash
curl https://api.anthropic.com/v1/organizations/external_keys \
  -H 'Content-Type: application/json' \
  -H 'anthropic-version: 2026-10-21' \
  -H "Authorization: Bearer $ANTHROPIC_API_KEY" \
  -d '{"provider_config": {"kms_arn": "arn:aws:kms:us-east-1:111122223333:key/abcd1234-5678-90ab-cdef-000011112222", "type": "aws"}, "user_profile_id": "uprof_01SDCCSbTxrXDpWc1phhtcfK"}'
```

An example 200 response returns `provider_config` with two more fields, `"region": "us-east-1"` and `"role_arn": "arn:aws:iam::111122223333:role/anthropic-cmek"`. The beta endpoint being called is Create External Key.